**What Your own server certificate asks of you**

**Your own server certificate** puts three tasks on the team deploying a Claude Enterprise MCP tunnel: creating a dedicated certificate authority (CA), issuing the server certificate for the `mcp-proxy` proxy, and renewing it. In exchange, the CA key never enters the deployment, which neither **Your own CA** nor **Setup token** offers. Deployments done with `kubectl apply` or Kustomize have to use this option.